**`rbac_groups.members.list` and `rbac_groups.members.add`**

`client.beta.organization.rbac_groups.members.list(rbac_group_id, **params)` lists the members of an RBAC (role-based access control) group in the Anthropic Python SDK and returns `SyncPageCursor[BetaRBACGroupMember]`. `members.add(rbac_group_id, **params)` adds a member and returns one `BetaRBACGroupMember`. Both are beta methods, both take the group ID as their first argument, and both call /v1/organizations/rbac_groups/{rbac_group_id}/members, `list` with GET and `add` with POST.

```python
# client is an SDK client; the dicts hold request parameters
members = client.beta.organization.rbac_groups.members.list(rbac_group_id, **list_params)
member = client.beta.organization.rbac_groups.members.add(rbac_group_id, **add_params)
```